**Chunk IDs in re-ranking**

Unique chunk IDs keep LLM-based re-ranking efficient. Re-ranking is the step where Claude reorders merged search results by relevance. In the Claude Academy course "Claude with Amazon Bedrock", each text chunk is assigned a unique ID ahead of time, and Claude is asked to return only those IDs in the correct order. Requesting the full text chunks instead would be inefficient, because the caller would wait while Claude copied large amounts of text.